A comment, commit, piece of code, wiki edit, issue or other contribution that is out of line with the conduct rules can be removed, edited or rejected, with the reasons for the moderation decision communicated when appropriate. Doing so is both a right and a responsibility of community leaders, who also clarify and enforce the standards of acceptable behavior. Behavior that they deem inappropriate, threatening, offensive or harmful is met with appropriate and fair corrective action. These duties are set by the Code of Conduct of the GitHub repository anthropics/claude-code-playground.